**One project's history, read from its blank rows**

An analyst traces a research team's spend with a Usage and Cost Analytics API report grouped by both project and project tag (beta, header `analytics-usage-cost-2026-08-24`). Grouping by both matters, because it keeps apart the two expected kinds of blank row: rows with no project ID, which never have a tag value, and rows with a project ID but no tag value.

**The early period.** The team worked before reporting by project was available to the organization. Most usage from that time lands in a row with no project ID.

**Sessions that gained a project.** Several sessions have a project today, yet some of their usage had no project assigned when it occurred. That usage can also appear without a project ID.

**The untagged stretch.** For a while the project existed with no value for the tag. Usage from that stretch shows the project ID and an empty tag value, since the project had no value when the usage occurred. An upgraded project whose tags weren't copied produces the same kind of row.

**Work on a laptop.** One engineer used Claude Code on their own computer for a project that they can't open. Some usage of this kind, from Claude Code or Cowork, has no project ID. The project might be deleted, belong outside the organization, or be another person's private project.

**This morning.** An admin changed the project tag, and the report still shows the previous value. After a recent change, the step is to check the report again later.

To see the blank-tag rows without the rest, the analyst filters for usage with no value. A report that includes chat and session tags has separate guidance for a `null` `tags.claude_apps` value.